**Two habits with the most effect on Claude Code costs**

Clearing the session between unrelated tasks and choosing a model that fits the job are the habits that do the most to control Claude Code costs on an API or cloud-provider plan. `/clear` drops stale context that would otherwise waste tokens on every later message, and `/model` lets a developer move lighter, well-scoped tasks to Sonnet, which costs less than Opus. Skipping these habits leaves long uncleared sessions and Opus as the default, the usual sources of unexpectedly high spend.